Someone working through a paper, a long report with page numbers, a group of several PDFs at once, or a scan attached to the conversation is dealing with exactly the cases that one Claude marketplace plugin lists as its intended uses. That plugin is PDF Token Saver. Its listing on claude.com gives those four situations as the ones it is for.